**Reading the Snowflake marketplace entry: stated features and claimed benefits**

The "Snowflake" entry in the Claude marketplace on claude.com describes the Snowflake MCP (Model Context Protocol) server, which users can add to Claude. The entry mixes plain statements of what the server offers with claims about how well it works, and the two can be set side by side.

| Feature | What the listing states | What the listing claims about it |
|---|---|---|
| Data retrieval | The server retrieves structured and unstructured data from the user's Snowflake account | Retrieval happens "securely and easily" |
| Cortex Agents | The server supports Cortex Agents | The server "empowers teams to unlock deep insights from their data" |

The middle column records capabilities. The right-hand column holds the listing's own wording about their value, and those phrases should be attributed to the listing when repeated.

Cortex Agents appears twice in the entry. It is mentioned once in the description, where support for it is tied to the claim about teams gaining deep insights from their data. It appears again in the list of tools.

That list has two items, Cortex Agents and Cortex Search. Cortex Search appears only there, so a reader who looks at the description alone would miss the second of the two tools that the Snowflake listing names.